**Skilljar courses and the organization they count toward**

Skilljar is the former course site from which members can bring courses over to Claude Academy. If bringing a course over came before enrolling in it on Claude Academy, the enrollment counts toward the organization or personal account that the member was signed in to when they first brought courses over. When any of those courses counts toward your organization, later arrivals from Skilljar can too. The Admin API lists current members' enrollments that count toward your organization.